**List Bundle Targets (Claude API, beta)**

List Bundle Targets is a beta endpoint in the Claude Tag part of the Claude API. It answers the question of where a given Claude Tag Bundle is attached, returning the Slack channels and Slack workspaces in question. The method is GET, and the Bundle's identifier goes into the path:

```
GET /v1/organizations/claude_tag/bundles/{bundle_id}/targets
```

Each listed channel or workspace comes back as a Bundle Target. Only channels and workspaces owned by the organization appear.